**Delete a Memory Store on Amazon Bedrock is permanent**

`DELETE /anthropic/v1/memory_stores/{memory_store_id}`, the Claude API's beta Delete a Memory Store endpoint on Amazon Bedrock, has two lasting effects. First, the deletion can't be undone. Second, the ID of the deleted store, a string of the form `memstore_...`, stays out of use, since no other memory store can take it. A developer calling this endpoint should treat both the store and its ID as gone for good.